Tobias does data work on an ultrawide monitor with his terminal stretched across the whole screen. Claude's explanations run from one edge to the other, and his eyes lose their place at the end of each line. Shrinking the window helps the paragraphs, but then the wide comparison tables and long lines of SQL have less room.

Claude Code has a setting made for this trade-off, called `maxProseWidth`. Version 2.1.282, released September 24, 2026, added it. The setting caps how wide Claude's prose gets in a wide terminal, and the cap applies to prose only: tables and code blocks keep the full width. With `maxProseWidth` set on Claude Code 2.1.282 or later, Tobias can leave the window maximized, read narrower paragraphs, and still see his tables and queries across the entire screen.